The README for Lukas's Claude Code plugin opens with a bold line telling people to enable two other plugins first. Half of his users skip it and then report that nothing works.

A plugin can declare that requirement in its manifest. The `dependencies` field in `.claude-plugin/plugin.json` lists the plugins that must be enabled for this one to work. Each entry takes one of three forms: a bare `"name"`, a `"name@marketplace"` string, or an object shaped as `{ "name": "...", "marketplace": "...", "version": "..." }`.

```json
{
  "name": "deploy-tools",
  "dependencies": ["secrets-vault", "log-viewer@partner-plugins"]
}
```

Bare names resolve against the plugin's own marketplace, so `secrets-vault` is looked up where `deploy-tools` is published. For a plugin in another marketplace, Lukas names that marketplace, as the second entry does.